**Reference: the tools of the Clio plugin for Claude**

The Clio plugin, which brings Clio's legal AI agent Vincent into Claude, lists 24 tools. They can be sorted into four groups according to the kind of work that they relate to.

**Research and citation (seven tools).** This group consists of `start_research`, `search_legal_documents`, `get_legal_document`, `search_courts`, `match_authority`, `get_authority_match` and `show_cited_authorities`.

**Documents (eight tools).** The document tools are `attach_document`, `get_file_status`, `show_documents`, `list_collections`, `read_review_table`, `list_output_documents`, `get_output_document` and `export_document`. A review table, the object named in `read_review_table`, is the grid that the plugin returns when the same questions are asked across a set of contracts or filings.

**Live conversations and approvals (five tools).** Here the plugin offers `get_live_conversation`, `get_live_conversation_event`, `respond_to_interruption`, `list_approval_keys` and `stop_conversation`.

**Earlier conversations (four tools).** Users of the plugin can pick up where they left off and carry on a previous conversation instead of beginning again. The related tools are `continue_conversation`, `list_conversation_history`, `get_conversation_messages` and `get_conversation_metadata`.

The names follow a verb-first pattern. Eight begin with `get_`, four with `list_`, two with `search_` and two with `show_`. The remaining eight each have their own verb: `attach_`, `continue_`, `export_`, `match_`, `read_`, `respond_`, `start_` and `stop_`.